**Q: I'm new to Claude Managed Agents. My agent has to look up orders in our API. Do I give it a shell and our API key?**

Neither is needed. In Claude Managed Agents (beta), declare a custom tool, which your own application executes. The key for the order API stays in your application, so the agent holds no credential and no `bash`. In Python:

```python
tools = [
    {
        "type": "custom",
        "name": "lookup_order",
        "description": "Look up one order by its ID. Returns the status, the items, and the delivery date.",
        "input_schema": {
            "type": "object",
            "properties": {
                "order_id": {
                    "type": "string",
                    "description": "The order ID from the ticket",
                },
            },
            "required": ["order_id"],
        },
    },
]
```

Validate the input of every call, for example by confirming that the order belongs to the ticket's sender, and restrict what the tool can touch. Because `lookup_order` only reads and your application checks its calls, it can remain on `always_allow`, the default permission policy for custom tools, which passes each call through without a server check.